# Review: prompt support in an MCP server

**Proposed change.** A Model Context Protocol (MCP) server targeting specification version 2026-07-28 adds prompt templates. It returns this in its `DiscoverResult`:

```json
{ "capabilities": {} }
```

The handler for `prompts/list` hides the `code_review` prompt until some other request has been made on the same connection. It also filters prompts by the scopes granted to the caller. Nothing is sent to clients when a prompt is added.

**Blocking: declare the capability.** A server that supports prompts MUST declare `prompts` in its `DiscoverResult`. The `listChanged` flag tells clients whether the server will emit notifications when the available prompts change.

```json
{ "capabilities": { "prompts": { "listChanged": true } } }
```

**Blocking: remove the connection-based hiding.** Having declared the capability, the server MUST answer `prompts/list` with the prompts currently available to the requesting client. An empty set is allowed, and so is a set that changes over time. The set MUST NOT differ per connection or shift as a side effect of other requests on that connection, which is what this handler does.

**Approved: the scope filter.** The set MAY depend on the authorization presented on the request. Credentials arrive as input to each request and are not connection state, so returning only what the caller's scopes permit is within the rules.

**Requested: send the notification.** A server that declared `listChanged` SHOULD notify clients when the list changes. The recipients are clients that opened a `subscriptions/listen` stream with `promptsListChanged: true`.

```json
{
  "jsonrpc": "2.0",
  "method": "notifications/prompts/list_changed",
  "params": {
    "_meta": {
      "io.modelcontextprotocol/subscriptionId": "listen-1"
    }
  }
}
```